Claude Code's `Refusing to use <path> as an isolation worktree` error also covers a directory whose `.git` entry Claude Code can't read. An isolation worktree is the separate git checkout that a session or subagent works in, and Claude Code checks a directory's git identity before adopting it for that role. When the `.git` entry exists but is unreadable, Claude Code refuses the directory instead of assuming that the worktree is safe.